Tendai is a graduate student building a search tool for his lab's collection of paper abstracts, with Redis as the store. Partway through, he needs to confirm how a feature is described in the official documentation, and he would prefer an answer drawn from the published pages themselves over one recalled from general advice.

Redis Development, a plugin listed in the Claude plugin marketplace at claude.com/marketplace/plugins/redis-development, includes this capability. Alongside its best-practice guidance on data structures, the query engine, vector search, caching, and performance optimization, the plugin offers live lookup of the official redis.io documentation. For Tendai, that means one plugin serves two needs: recommended practices for his vector search design, and a way to consult what redis.io itself says when a detail has to be checked. To get both, he installs the plugin listed under the slug `redis-development`.